Between site visits, a building contractor sits in his truck with only a phone. A client wants a cost estimate as a spreadsheet, and his habit is to jot the numbers in a notes app and wait until evening, when he can reach his laptop and ask Claude there.

The phone is enough. Claude Mobile supports file creation on both Claude for iOS and Claude for Android, so he can describe the estimate in plain language and receive an Excel file, or a Word document, PowerPoint presentation or PDF. On Free, Pro, Max and Ultra plans the feature is on by default. To check, he opens the side menu, taps the gear (or his initials or photo) to reach Settings, selects "Capabilities", and looks at the Code execution and file creation toggle. On Team and Enterprise plans, organization owners can disable the capability for everyone.